**Q: My Claude Code plugin has a growing pile of command files in one folder. Does Anthropic's plugin-dev plugin show a way to split them into groups?**

Yes. The advanced example in plugin-dev's plugin-structure skill (anthropics/claude-plugins-official) describes a sample plugin, enterprise-devops, whose commands are Markdown files sorted into category subdirectories. `commands/ci/` holds build.md, test.md and deploy.md; `commands/monitoring/` holds status.md and logs.md; and `commands/admin/` holds configure.md and manage.md. The plugin's manifest, `.claude-plugin/plugin.json`, then lists each of the three subdirectories in a `commands` array:

```json
"commands": [
  "./commands/ci",
  "./commands/monitoring",
  "./commands/admin"
]
```

Each entry in that array names a folder, not an individual command file.